**"Service account no longer exists": rebuild from zero?**

*The Console shows that message on our Linked billing app. I'm about to delete it and register a new one. Any reason not to?*

Keep the app. That message means its operator service account, the account that bills your linked customers, was archived. The Console displays a **Delete app** button, but deletion isn't needed.

In Linked billing (beta), an archived operator means that nothing can bill as your app and `auth.claude.com` refuses every code exchange. Both last until the app has a new operator service account, and each customer then has to link again.

Check the app's default workspace too. If it's also archived, the Console can't select a new service account, and you need to contact [Anthropic support](https://support.claude.com/en/articles/9015913-how-to-get-support).